Interception in the Model Context Protocol (MCP) is not planned to stop at MCP's own operations. LLM completions and custom application-specific workflows also shape an agent's context, so the design is to be extensible to them, alongside tool calls, resource reads, prompt gets, sampling, and elicitation. The planned mechanism covering these operations is the set of lifecycle event hooks that the MCP Interceptors Working Group placed in scope in its charter of 2026-04-21.